**Q: I'm new to Pixeltable and honestly have no idea how to lay out my tables for a multimodal project. Is there anything in the Claude plugin that helps with the design stage?**

The Pipeline Architect agent handles that stage. It is one of two specialist agents in the Pixeltable plugin on the Claude marketplace, and its job is to design Pixeltable schemas for multimodal ML (machine learning) pipelines. A design from the Pipeline Architect maps out five kinds of pieces: tables, views, computed columns, indexes, and user-defined functions (UDFs). The plugin's listing says that this agent, like the plugin's Debugger agent, encodes Pixeltable-specific best practices and anti-patterns to help you avoid common pitfalls.